A computer science student named Tobias wrote his own loop to turn Zoom video frames into displayable colours on Linux, and playback stutters. He wonders which alternatives are faster and how much extra work each costs.

The Zoom plugin's Linux Video SDK guide, part of Anthropic's knowledge-work-plugins repository, ranks four ways of getting from the SDK's YUV frames to an RGB picture. Manual conversion on the CPU, which is what Tobias wrote, is the slowest, though simple. The libyuv library, which uses SIMD, is fast and still simple. An SDL2 YUV texture is very fast and also simple; SDL2 supports YUV textures natively, so the app does no RGB conversion itself. An OpenGL shader is the fastest of the four, but the guide rates it complex. By that ranking, Tobias can gain speed with libyuv or SDL2 without taking on added complexity.